A Claude API agent that takes many turns to finish a task waits for a first token again on each turn. That repeated wait, called time to first token or TTFT, is charged per request, which is why the total often depends more on how many model calls the loop makes than on anything else. Changes that remove calls or run them side by side fall under agent-loop efficiency.